**Printing Claude's reply as a string in the TypeScript Agent SDK**

To show a person what Claude wrote, a program has to turn streamed messages into one string. The method is to keep only assistant messages, select their text blocks and concatenate them. That is a `msg.type === "assistant"` check followed by filter, map and join on `msg.message.content`:

```typescript
const q = query({ prompt: "Hello!", options: { model: "claude-opus-4-7" } });

for await (const msg of q) {
  if (msg.type === "assistant") {
    const text = msg.message.content
      .filter((block) => block.type === "text")
      .map((block) => block.text)
      .join("");
    console.log(text);
  }
}
```

An identical loop body handled each `SDKMessage` from the V2 `session.stream()` on Agent SDK 0.2.x, before 0.3.142 removed that API.